At a local newsroom, a tool sends years of city council minutes, roughly 700K tokens, to Claude Opus 4.8 in one request. The editor asks to try a Sonnet model, and the developer starts sketching code to split the minutes, assuming Sonnet accepts less text.

That code is unnecessary. Every current Claude Sonnet model has a 1M-token context window and up to 128K output tokens, which are the same limits as the current Opus models. Four Sonnet models are current and Active: `claude-sonnet-4-6`, `claude-sonnet-5`, `claude-sonnet-5-5` and `claude-sonnet-5-6`.

The developer can confirm the live figures through the Models API with a Python SDK `client`:

```python
for alias in ["claude-sonnet-4-6", "claude-sonnet-5",
              "claude-sonnet-5-5", "claude-sonnet-5-6"]:
    m = client.models.retrieve(alias)
    print(m.display_name, m.max_input_tokens, m.max_tokens)
```

Here `max_input_tokens` is the context window and `max_tokens` is the max output.